The environment worker in the Python, TypeScript, and Go Anthropic SDKs traces the tools that it runs in a Managed Agents self-hosted sandbox, a setup where your own sandbox executes the tools. The worker emits one OpenTelemetry span per tool run and groups its spans under an `anthropic.environment.work` span for each work item. To receive them, set up SDK tracing in the worker's process and allow network traffic from the sandbox to your observability platform or OpenTelemetry Collector.